**The Claude Code wizard for Google Vertex AI asks how I authenticate to Google Cloud. Which answer, and what comes after?**

Pick Application Default Credentials from `gcloud`. Those are the Google Cloud credentials Claude Code uses when it calls Claude on Google Cloud's Agent Platform (formerly Vertex AI), and you create them beforehand:

```bash
gcloud auth application-default login
```

That sign-in is separate from the gcloud CLI's own login (`gcloud auth login` or `gcloud init`). Once you've chosen the credential type, the wizard needs two more values from you: your Google Cloud project ID and a region, for example `global`. No Anthropic API key is involved on the Google managed service.